**Q: How do I run `clear-addin-cache` without deleting something by accident?**

The `clear-addin-cache` scripts in the claude-for-msft-365-install plugin, which clear a sideloaded Claude for Office manifest, dry-run by default. With no arguments they list every registered add-in so you can confirm the ID. Passing the ID does a dry run, and nothing is removed until you add `--apply` (macOS) or `-Apply` (Windows). Passing the ID directly is preferred; a manifest path is an optional convenience that only reads the `<Id>` for you.

```bash
./scripts/clear-addin-cache.sh                          # list only
./scripts/clear-addin-cache.sh --id <GUID>              # dry run
./scripts/clear-addin-cache.sh ~/path/to/manifest.xml   # dry run via manifest
./scripts/clear-addin-cache.sh --id <GUID> --apply      # remove
```

```powershell
.\scripts\clear-addin-cache.ps1
.\scripts\clear-addin-cache.ps1 -Id <GUID>
.\scripts\clear-addin-cache.ps1 -Id <GUID> -Apply
```